**`model` comes from the response**

`model`, on a `results.jsonl` row in the `/claude-api hillclimb` eval loop, is copied from the Claude API response and never from config. The reason is pricing: `cost_usd` is derived as the row's `model` × `usage`, with `judge_model` × `judge_usage` added when those keys exist.

```json
"model": "claude-opus-5-6",
"usage": {"input_tokens": 1200, "output_tokens": 480}
```

Swapping models therefore cannot leave a stale rate behind, and the eval runner does no cost arithmetic.